**Checking from Terraform whether the Compliance API is on**

A Terraform configuration can find out whether an Anthropic organization has the Compliance API turned on. The Anthropic Terraform provider, developed in the anthropics/terraform-provider-anthropic repository on GitHub and currently in public beta, supplies a data source for that question. Running `terraform init` installs the provider from the Terraform Registry when the configuration uses its only official source address:

```hcl
source = "anthropics/anthropic"
```

Within that provider, the data source that reports the on-or-off status of the Compliance API is called `anthropic_compliance_settings`.